By mistake, a podcast network's developer pointed a setup script at a 90 KB file containing many concatenated keys instead of the single private key. The Claude Tag API answered `400` with no error code.

In this beta API, for Claude Enterprise organizations only, two secret fields of a Bundle credential are limited to 65,536 bytes: `key` for `gcp_service_account_key` and `private_key` for `oauth2_jwt_bearer`. The latter must be an unencrypted RSA private key in PEM format. With the Python SDK, the size can be checked first:

```python
from pathlib import Path
import anthropic

pem = Path("private-key.pem").read_text()
assert len(pem.encode()) <= 65536

client = anthropic.Anthropic()
credential = client.beta.organization.claude_tag.bundles.credentials.create(
    "capp_011CZkZjLP1cWxj5EtMmdgbq",
    display_name="Ad sales CRM",
    allowed_hosts=["crm.example.com"],
    auth={
        "type": "oauth2_jwt_bearer",
        "private_key": pem,
        "token_endpoint": "https://login.example.com/oauth2/token",
        "issuer": "crm-client",
        "audience": "https://login.example.com",
    },
)
```

A value over the limit in either field produces the same `400` without a code.